Navigating apps, interacting with a user interface and running automated QA testing on an Android device are jobs that a large language model agent can perform with neither a traditional computer-vision pipeline nor a preprogrammed script. That is the claim made in the Claude marketplace listing for Android-MCP, a lightweight MCP server that links AI agents to Android devices and presents these three jobs as examples of the real-world tasks it supports.